**Where do standing instructions go in a Claude API request, like "you're a coding assistant"? I'm using Python.**

They go in the system prompt, which is the top-level `system` parameter of `client.messages.create`, alongside `model` and `messages`. In the Anthropic Python SDK a plain string works:

```python
response = client.messages.create(
    model="claude-opus-5-6",
    max_tokens=16000,
    system="You are a helpful coding assistant. Always provide examples in Python.",
    messages=[{"role": "user", "content": "How do I read a JSON file?"}]
)
```

`system` also accepts a list of text blocks. That form lets you attach `cache_control` to a block for prompt caching. With `STABLE_SYSTEM` holding your prompt text, it looks like this:

```python
system=[{"type": "text", "text": STABLE_SYSTEM, "cache_control": {"type": "ephemeral"}}]
```